**Decision guide: which Android scenario answers your question?**

The partner-built Zoom plugin for Claude, found in the anthropics/knowledge-work-plugins repository, helps developers choose the right Zoom surface and shape an implementation. Its Android Meeting SDK skill sketches sample apps that embed Zoom meetings, and each design question below points to one of them.

**Does the app just need a meeting inside it, plus some diagnostics?** Look at the field-service meeting embed. A technician app there runs the meeting in the default UI (the SDK's own interface), gets attendee join tokens from its backend, and layers on device telemetry together with service-quality diagnostics.

**Does the app need to limit the controls or guide people through a workflow?** The branded healthcare consult fits. Its advice is to take the default UI first because of reliability, and afterwards to bring in custom UI, an interface built by the developer, in phases. Constrained controls and guided workflows are the purposes named for that custom work.

**Is the concern what happens to the code when the SDK is upgraded?** The training/coaching session app addresses it. An enum is a named set of constant values, and the scenario uses migration-safe handling for SDK enums that get renamed from one upgrade to the next.

Both the technician app and the consult app begin with the default UI. Only the consult scenario describes a later move to custom UI.